While reviewing a dashboard with Claude Code, Fatima, a product analyst, left the session untouched during a call. Her next browser request came back with a puzzling line: "Receiving end does not exist".

The wording is cryptic, but the cause in Claude Code's Chrome integration is specific. The service worker of the Claude in Chrome extension, the background part of the extension, went idle. To fix it, Fatima runs the following at the Claude Code prompt:

```text
/chrome
```

She then selects "Reconnect extension" from the menu and asks Claude to continue with the dashboard. If browser tools don't return and her Claude Code is older than v2.1.290, she should update it, because in earlier versions "Reconnect extension" didn't restart a failed connection.